**Working on a Claude Approvals policy from Claude Code**

A person who has a Claude Approvals policy file or classifier may want it explained, edited, or tuned. Claude Code covers all three needs with one skill, provided the version is v2.1.331 or later and feature-flag fetching is in place. That skill is `/claude-approvals`, and whatever you write after the command name tells it what to change or explain.